**Q: My Claude Agent SDK project runs fine on the API credits from my Ultra plan. Claude Code, in the same organization, tells me to add funds. Bug?**

It's expected. The monthly API credits included with Claude Max, Ultra, and Team plans cover the Claude API, Claude Managed Agents, the Claude Agent SDK, and the playground in the Claude Console. Claude Code is not on that list. When an organization holds only these plan credits and starts a Claude Code session, nothing in the balance can pay for it, and Claude Code displays:

```text
Credit balance too low · Add funds: https://platform.claude.com/spending/billing
```

The message can therefore appear while plan credits remain unspent, which explains why your Agent SDK project keeps working.